**Q: "AI Fluency" is just a fancy way of saying you get work done faster with a chatbot, right?**

Speed is only part of it. The Claude Academy course "AI Fluency for small businesses" defines AI Fluency as the ability to use AI in ways that are efficient, effective, ethical and safe. Efficiency is one of four qualities in that definition, and effectiveness, ethics and safety stand alongside it. A shop owner who produces work quickly with an AI assistant but ignores whether the result is effective, or whether the use is ethical and safe, would be covering only one of the four qualities that the course names.